**A variable set in the terminal never reaches the MCP server under test**

A developer sets `ROOMS_API_KEY` in the terminal, starts the MCP Inspector to test a Python MCP server, and the server still lacks its API key. This happens because the Inspector doesn't forward that terminal variable to the server it launches. The same holds for other variables the server reads, a test API's URL among them. The fix is to name each one at the end of the command:

```bash
npx @modelcontextprotocol/inspector python path/to/server.py -e ROOMS_API_KEY=YOUR_KEY
```

The option that delivers the value is `-e`.